**Passing a chat history along**

Amara works on a language tutoring app and wants Claude to write the next tutor reply for thousands of saved chats in bulk. She has been pasting each transcript into one long string, partly because students often send two messages in a row.

In the Message Batches API (beta endpoint `POST /v1/messages/batches`), each request's `params` has `messages`, an array of prior conversational turns. Every entry is an object with a `role` and `content`:

```json
[
  {"role": "user", "content": "Hello there."},
  {"role": "assistant", "content": "Hi, I'm Claude. How can I help you?"},
  {"role": "user", "content": "Can you explain LLMs in plain English?"}
]
```

Claude models are trained on alternating `user` and `assistant` turns, and consecutive turns of the same role are combined into a single turn, so back-to-back student messages can go in as they are. A single request holds up to 100,000 messages.